An attorney at a shipping company received evidence out of order: an email from March turned up last week, long after he had recorded an interview about events in May. He wants a timeline showing what happened when.

The memo produced under the internal-investigation skill, in the employment-legal plugin of Anthropic's claude-for-legal repository, includes one as Appendix A, Chronology of Events. It is auto-generated from investigation log entries sorted by `date_of_event` (when the event occurred), not `date_logged` (when the entry was recorded). The March email therefore precedes the May events. Each line uses this format:

```
Date | Summary | Source (Entry ID)
```

Appendix B, Documents Reviewed, is a summary table drawn from `documents-reviewed.yaml`, the file that logs reviewed documents.